If you have work in the old Claude Science desktop app and want it in Claude, or you have questions about the move, the address to visit is claude.ai/move-claude-science. Members of Team and Enterprise plans should know that permission from an admin may be needed before they can proceed.